**Q: Got a Claude summary with sections like `<parties involved>...</parties involved>`. Quickest way to turn that into a dict in Python?**

Use a regular expression with a backreference. The Claude Cookbook's summarization guide provides `parse_sections_regex`:

```python
import re

def parse_sections_regex(text):
    pattern = r"<(.*?)>(.*?)</\1>"
    matches = re.findall(pattern, text, re.DOTALL)
    parsed_sections = {}
    for tag, content in matches:
        items = [item.strip("- ").strip() for item in content.strip().split("\n") if item.strip()]
        parsed_sections[tag] = items
    return parsed_sections
```

The `\1` makes the closing tag match the opening tag's name, and `re.DOTALL` lets the content span several lines. For each match, the function splits the content by line, skips blank lines and strips hyphens and spaces from the ends of each item. The result is a dictionary keyed by tag name, so `parsed_sections["parties involved"]` holds a list with entries like "Sublessee: Taberna Capital Management, LLC".